**Status `200` or `202`: when testing a new MCP tunnel host is done**

Testing of a newly added Docker Compose host in a Claude Enterprise MCP tunnel ends when that host itself has logged a finished request with status `200` or `202`. To get there, bring the stack up with `docker compose up -d`, confirm the connection, and keep sending tool calls through the tunnel. Other installs may pick up some of those calls, so watch the new host's own output. The line to look for is `request completed`, in its `mcp-proxy` log.